A toxicologist does nearly all of her work in a browser, moving between a shared lab computer and her office laptop. She wants Claude to read her Benchling study records and wonders whether that is possible from the browser tab she already uses.

It is. The Benchling connector, which lets Claude pull data directly from a Benchling workspace, is a remote connector, so it works in Claude on the web. She opens Claude in her browser, goes to Customize → Connectors, connects Benchling, and signs in with her Benchling account.

From that point Claude can access her electronic lab notebooks, experimental protocols, and study data. She can ask in everyday language for a summary of two studies, with a table of their key differences and links to the notebook entries behind it.